# Runbook: a nightly append-only check

Use this procedure if you maintain your own verifier for the Access Transparency transparency log, which Anthropic serves in beta through the Compliance API. The job asks the log to prove that it still extends a checkpoint you saved. A checkpoint is a signed statement that commits to all entries so far, and its tree size is the number of entries it covers.

1. **Read the tree size of the saved checkpoint.** If it is 0, skip the proof and adopt the latest checkpoint directly, since every log extends the empty log.

2. **Request the consistency proof.** Pass the saved size as `from`. For a checkpoint of size 1180:

```bash
curl --fail-with-body -sS -G \
  "https://api.anthropic.com/v1/compliance/transparency_log/consistency" \
  --data-urlencode "from=1180" \
  -H "x-api-key: $ANTHROPIC_COMPLIANCE_ACCESS_KEY" \
  -H "anthropic-version: 2026-10-21"
```

   The `from` parameter is a required integer between 1 and the latest checkpoint's tree size, inclusive. Anything outside that range returns `400`. The string parameter `organization_id` is optional.

3. **Read the three response fields.** `type` is always `transparency_log_consistency_proof`. `hashes` holds the base64 proof hashes in RFC 9162 order. `checkpoint` is the latest signed checkpoint, where the proof ends, and it carries the new tree size.

4. **Accept an empty proof on a quiet night.** When `from` equals the latest tree size, the endpoint returns the empty proof.

5. **Verify, then keep the returned checkpoint** for later runs.

6. **Classify failures carefully.** When the log cannot prove that it extends a checkpoint it previously signed for you, record a verification failure and not a usage error. A `400` caused by sending `from=0` is a bug in the job. A `400` caused by a signed checkpoint whose size exceeds the latest tree size belongs in the verification-failure category.